Friday afternoon arrives, and a freelance translator knows she promised something to at least two people this week, though she is no longer sure what. She has also been discussing a bilingual children's book with a friend for some time and wants to start on it without restating every goal and limit. Her wearable captured those conversations.

Areta, a Claude marketplace plugin that turns conversations recorded by a wearable into memories, lists uses that match her situation. Its listing suggests using it with Claude to "Reflect on your week, recover commitments, or develop a project from the goals and constraints you have already discussed." She can connect Areta to Claude and look back over the week, retrieve the promises she made, and develop the book project from what she and her friend already agreed they wanted and had to work within.